**Error code `-32602` for MCP resources**

`-32602` is the JSON-RPC Invalid Params error code. In version 2026-07-28 of the Model Context Protocol (MCP) specification, it is also the required answer when a client requests a resource that does not exist: the server MUST return a JSON-RPC error carrying this code. A resource is URI-identified data that a server exposes as context for language models. Earlier protocol versions used `-32002` for the same situation.

```json
{
  "jsonrpc": "2.0",
  "id": 5,
  "error": {
    "code": -32602,
    "message": "Resource not found",
    "data": {
      "uri": "file:///nonexistent.txt"
    }
  }
}
```